**Q: If I add Anthropic's frontend design skill, it only gets loaded when I'm building a web interface, and stays out of the way otherwise. Have I got that right?**

You have. Anthropic's frontend design skill is an Agent Skill that provides specialized guidance on typography, color theory and animation, and it activates only when building web interfaces.

The mechanism is progressive disclosure, the way Agent Skills protect the context window: at runtime only a skill's metadata, meaning its name and description, is shown to the model, and the full SKILL.md instructions are read when the skill is needed. For the frontend design skill, this means its guidance loads only when it is relevant.